**Counting tokens from Anthropic SDK client spans**

*Some of our Claude Messages API requests have only SDK-side OpenTelemetry spans, while others have API spans too. When should the SDK span feed our token count?*

Use it only when the request has no API spans. In that case, take the `anthropic.messages.create` span with the kind `CLIENT` and sum `gen_ai.usage.input_tokens` and `gen_ai.usage.output_tokens`. If the API compacts the request's context, add two more attributes from the same span: `anthropic.usage.compaction.input_tokens` and `anthropic.usage.compaction.output_tokens`.

For a request that does have API spans, skip the client span, since including it would count tokens twice. Count those requests from `anthropic.model_request`, `anthropic.compaction`, and `anthropic.session.outcome_evaluation` instead.